**Code review question: a teammate says deleting an Agent Skill is low-risk because Anthropic's API rejects the call if the Skill still has versions. True?**

Only for requests that send the `skills-2025-10-02` beta header. Under that beta, deleting a Skill returns a 400 error as long as any version exists. Without the header, the current Skills API behaves differently: `DELETE /v1/skills/{skill_id}` removes the Skill and all of its versions in one call. This Python SDK line therefore takes the whole version history with it:

```python
import anthropic

client = anthropic.Anthropic()

client.skills.delete(skill_id="skill_01AbCdEfGhIjKlMnOpQrStUv")
```

If your team counted on the beta's refusal as a safeguard, add your own check before the delete call when you migrate.